On Friday evening, a city planner shuts down a desktop assistant built on `claude-opus-5-6` while a traffic simulation is in progress. The simulation dies with the process. On Monday the saved conversation is sent again, and Claude waits for numbers that no longer exist.

Simulations here use async tools on the Claude Messages API, so the call's latest `tool_result` still has `status: "running"`. The API reads a call's state only from the conversation, and it never demands that a call be ended. Left in that state, though, the call can make Claude wait for a result that never arrives.

Whenever the application stops work on a conversation, as with a user cancellation or a process shutdown, it should end each running call by writing a `failed` result into `messages`. The exception is a call whose real outcome the application can still send later.